**Right thread, right opt-in, zero deltas. What's wrong?**

*Claude Managed Agents multiagent session. I open the worker's thread stream with `event_deltas[]` set to `agent.message`. The worker does its job and reports to the coordinator, but I get no preview text.*

Your request may be entirely correct. In Managed Agents (beta), a thread stream previews only plain assistant text. A subagent's reply to its coordinator is a different kind of output: it travels as an `agent.thread_message_sent` event and is never previewed.

A worker that does nothing except report back therefore streams no deltas at all, even with a valid opt-in on the correct thread. The fix lies in the worker's prompt, which has to make it write the answer as a plain assistant message in its own thread before reporting to the coordinator.